# Code review: four calls that don't match the Anthropic Go SDK's beta signatures

The submitted change uses beta services from anthropic-sdk-go. Every line below assumes a method or a return value that the SDK does not have.

```go
// Submitted (incorrect)
file, err := client.Beta.Sessions.Resources.New(ctx, sessionID, addParams)
stream, err := client.Beta.Sessions.Threads.Events.StreamEvents(ctx, threadID, streamParams)
var dep *anthropic.BetaManagedAgentsDeployment
dep, err = client.Beta.Deployments.Run(ctx, deploymentID, runParams)
_, err = client.Beta.Deployments.Delete(ctx, deploymentID, deleteParams)
```

**Attaching the file.** The method that adds a file resource to a session is `Add`. It takes the session ID and an `anthropic.BetaSessionResourceAddParams`, performs POST /v1/sessions/{session_id}/resources, and returns `*anthropic.BetaManagedAgentsFileResource`.

**Streaming the thread.** `StreamEvents` has one return value, `*ssestream.Stream[anthropic.BetaManagedAgentsStreamSessionThreadEventsUnion]`, so `err` must go. If a test stub matches on URLs, give it GET /v1/sessions/{session_id}/threads/{thread_id}/stream. A thread's path does not end in /events/stream.

**Running the deployment.** The result of `Run` is the run, typed `*anthropic.BetaManagedAgentsDeploymentRun`, and it cannot be assigned to a deployment variable. The call takes an `anthropic.BetaDeploymentRunParams` and goes to POST /v1/deployments/{deployment_id}/run.

**Cleaning up.** `client.Beta.Deployments` has no `Delete`. It does have `Archive`, which accepts an `anthropic.BetaDeploymentArchiveParams`, sends POST /v1/deployments/{deployment_id}/archive, and returns `*anthropic.BetaManagedAgentsDeployment`.

```go
// Revised
file, err := client.Beta.Sessions.Resources.Add(ctx, sessionID, addParams)

// streamParams is an anthropic.BetaSessionThreadEventStreamParams
stream := client.Beta.Sessions.Threads.Events.StreamEvents(ctx, threadID, streamParams)

run, err := client.Beta.Deployments.Run(ctx, deploymentID, runParams)
dep, err := client.Beta.Deployments.Archive(ctx, deploymentID, archiveParams)
```